"AI Fluency for creative work", a Claude Academy course, deliberately opens from a position of using no AI at all. From that baseline it hands learners two analytical tools, called the Creative Value Lens and the Production Lens. Creators apply them to work out whether AI belongs in their practice, where it fits, and how it should be used.